When reporting a problem with scvi-tools, include a minimal reproducible example and the full error traceback. State two version numbers as well: the Python version and the scvi-tools version, the latter read from the `scvi.__version__` attribute.

```python
import scvi

print(f"scvi-tools: {scvi.__version__}")
```

This four-item checklist for issue reports is set out in the troubleshooting guide for scvi-tools within Anthropic's bio-research plugin.